Anthropic's Benchling case study, which covers a biotech R&D platform that uses Claude in Amazon Bedrock, calls building effective AI in life sciences uniquely challenging. It gives three reasons. Biological data is fragmented, highly specialized and complex. Scientific workflows are nuanced and often opaque to machines. Concerns about intellectual property are also significant.